**I plan to start lots of Claude Managed Agents sessions against the same GitHub repo. Will every one of them be as slow to start as the first?**

Later sessions start faster. When you mount a repository in Claude Managed Agents, you attach it as a `github_repository` entry in the session's `resources` array, and it is cloned into the session container during initialization, before the agent begins execution. Repositories mounted this way are cached, so future sessions that use the same repository benefit from a quicker start. You still list the repository in `resources` each time you call `sessions.create()`, since a repository is attached to a particular session for that session's lifetime.